To pair a Bluetooth LE device with the Claude app on macOS or Windows, a user clicks Connect in the pairing window and selects the device from the scan list, and the OS asks for Bluetooth permission the first time. That window opens from Developer → Open Hardware Buddy…, but the Developer menu only appears after Help → Troubleshooting → Enable Developer Mode has been selected. These steps are needed because the feature behind them, the Hardware Buddy BLE bridge, ships switched off.